Before spending anything on experiments, the lead of an online bike shop's repair-advice bot wants to know whether Claude Haiku 5.5 is already rejecting conversations whose history the bot altered. The response logs can answer that.

The relevant mechanism is the preserved-thinking check: a replayed `thinking` block must match the `system` prompt, `tools` and messages that preceded it. Production responses on the Claude API show its effect in two ways. The first is 400 errors from this check on some requests. The second needs the `thinking-binding-controls-2026-08-01` beta header, sent alone without the `prefix_mismatch_behavior` field: a request that got no error then carries one `thinking_mismatch_allowed` entry for each block that failed.

The lead should search the logs for both signals. On Claude Haiku 5.5 with the field unset, either outcome can occur, and what one request got promises nothing about later ones.